**The Managed Agents beta flag, `managed-agents-2026-04-01`, and multiagent sessions**

One beta header, `managed-agents-2026-04-01`, covers Claude Managed Agents, including multiagent sessions, in which a coordinator agent delegates work to other agents. The SDK attaches it automatically to every `client.beta.agents.*` and `client.beta.sessions.*` call. The Python call below creates an agent that can delegate to copies of itself, and it passes no header argument:

```python
agent = client.beta.agents.create(
    name="Research assistant",
    model="claude-opus-5-6",
    system="Delegate independent sub-questions to copies of yourself. When a request needs dozens of sources read, start a workflow run.",
    multiagent={"type": "multiagent_20261001",
                "subagents": {"type": "enabled", "predefined_agents": [{"type": "self"}]},
                "workflows": {"type": "enabled"}},
)
```